**I assumed I'd have to configure something extra in Google Cloud so Anthropic can verify my workload's tokens. What do I set up for that?**

Nothing extra. When you use Workload Identity Federation (WIF) to reach the Claude API from Google Cloud, the identity token your workload gets from the metadata server is signed by Google, and its issuer is `https://accounts.google.com`. Anthropic can check such a token directly using standard OpenID Connect (OIDC) discovery, which relies on the discovery document Google publishes openly. Validation therefore needs no additional configuration in Google Cloud. Your Google-side job is attaching the right service account to the workload, plus the Workload Identity binding if you run on GKE. The issuer itself gets registered on the Anthropic side.